# Worked example: following a connection out of the Claude Code sandbox

A developer runs Claude Code in `auto` permission mode with Bash sandboxing on, so the operating system limits which hosts Claude's shell commands can reach. Claude needs to fetch a file from `api.example.com`.

**The route.** By default, the operating system blocks the command's direct connection. The command goes through a sandbox network proxy on the developer's computer, which compares the host with the allowed and denied domains. That check looks at hostnames, so it can leave room for domain fronting.

**The rule lookup.** The settings hold one allow rule, `WebFetch(domain:api.example.*)`. The sandbox can ignore a wildcard placed later in the name like that. An exact host, or the subdomain wildcard `*.example.com`, is the form to write. Suppose the rule is ignored, which leaves the host not allowed.

**Early refusals.** A denied domain, the `strictAllowlist` setting, or the managed `allowManagedDomainsOnly` setting can refuse the host before the permission mode sees it. None applies here.

**The permission mode.** The mode now decides, as it does in both sandbox modes and even with an empty list of allowed domains. In `auto`, Claude can name `api.example.com` in the command's `allowed_domains` parameter so the classifier reviews it with the command. A host Claude didn't name can be blocked.

**A second command.** Claude then runs a script that connects to a database on an allowed host, and it fails. Most database drivers ignore the proxy's environment variables, such as `HTTPS_PROXY`, so allowing the host doesn't help. If Claude asks to run the script unsandboxed and the command needs approval, the classifier decides, apart from actions no mode auto-approves.